**Decision guide: does the Chariot plugin for Claude fit the task?**

Chariot is a gift-processing plugin for Claude. These questions check a team's needs against what the plugin's marketplace listing describes.

**Is the organization a nonprofit?** The plugin is built for nonprofits and their finance teams. Its listing says that it brings the whole donation workflow into the conversation, and it spells that workflow out as records, deposits, reconciliation and reporting.

**Does the team need to adjust its automation?** Custom properties and policies automate the donation pipeline in Chariot, and the plugin lets users manage both. For properties, the listed tools are `create_property`, `assign_property` and `delete_property`. For enum options, they are `create_enum_option`, `bulk_create_enum_options` and `delete_enum_option`. For policies, they are `add_policy_section`, `add_policy_clause` and `delete_policy`.

**Does the team need to see financial records?** Users can read three kinds through the plugin: deposits, ledger transactions and invoices. The listing's verb for these records is "read," while its verb for properties and policies is "manage."

**Does the team need data for reports?** The plugin lets users export their data for reporting.

**Does the team want to set what the plugin can reach?** According to the listing, the connection uses secure OAuth access, OAuth being the method by which the user authorizes the plugin. The listing describes that access as scoped to exactly the data and actions that the user authorizes.